Download artifact content is an endpoint in the Compliance API, part of Anthropic's Claude API. Its stated purpose is to download the content of an artifact version for compliance purposes. A caller supplies the ID of one artifact version in the URL, and the response carries that version's full text. The endpoint is reached with `GET /v1/compliance/apps/artifacts/{artifact_version_id}/content`, under the `/v1/compliance/` path prefix.